**Which Claude Code version can trust a folder for one ultrareview run**

A script or CI job that needs to trust its folder for just one review requires Claude Code v2.1.309 or later. Earlier versions of the `claude ultrareview` subcommand did not accept the flag for this purpose, `--trust-workspace`. On a version that supports it, the command below is appropriate only for trusted code, because programs named in the folder's git configuration and project settings can then run.

```bash
claude ultrareview --trust-workspace
```